**`EnvironmentWorker` sync rules for memory stores**

`EnvironmentWorker` keeps a self-hosted Claude Managed Agents session's memory files in step with the store that Anthropic holds. Reconciling happens after tool calls, no more than once per sync interval, with 15 s as the default. Each pass goes both ways: remote changes are written to disk, and files the agent changed are uploaded. Every store directory contains a marker file, `.anthropic-memory-store`. The worker (Python, TypeScript or Go SDK) won't sync a directory in which that marker is missing or altered, so the file must be left alone.